**What do I give Claude so it can organize my business finances, and how do I get it in there?**

Give it a spreadsheet or a CSV file that holds your invoice data. That file is the required context for this task, because Claude analyzes and organizes the records in it before adding spreadsheet features. There are two ways to attach it. You can click the (+) in the chat bar and browse to the file, or you can drag the file and drop it into the chat box area. Either method works, so pick whichever is handier, then describe in your message what you want Claude to build from the invoices.